**Who issues the credential for Claude Enterprise RBAC and spend limit calls?**

*I'm building an internal dashboard for our Claude Enterprise org. Can I generate an `sk-ant-admin` key and get going, or do I have to ask somebody?*

Ask your primary owner. Claude Enterprise organizations don't call these endpoints with an `sk-ant-admin` key. They use a scoped key that the primary owner creates in claude.ai, carrying the scopes that match the calls you'll make. Reading custom roles, for example, uses `read:members`.

Current Anthropic SDK releases put the endpoints under `client.beta.organization`, the beta accessor for organization management:

- `.analytics` for the Claude Enterprise Analytics API
- `.rbac_groups` and `.rbac_roles` for role-based access control (RBAC) groups and roles
- `.spend_limits` for spend limits

Tell the primary owner which of these your dashboard needs so that the key gets the matching scopes.